You set `eager_input_streaming` to `true` on a Claude API tool to get fine-grained tool streaming, yet its input lands in a few large parts, or entirely when the call finishes. This can occur even though the unbuffered mode is on. The kind of tool whose input may be delivered in this way is a strict tool.